About a quarter passed before the first production agent reached a client, but later agents shipped into client environments in weeks. Alongside that gain came an uplift of roughly 30% in overall team productivity, and around 70% of senior team time moved away from systematic tasks such as data assembly and reporting toward client work requiring more judgment. Anthropic's case study attributes these results to JAKALA, the Milan-based data and AI company, and its use of Claude.